If you want to build software with Claude, the option to use in the Claude desktop app is Claude Code. When the goal is to hand a piece of work off, the fit is Cowork. For going back and forth with Claude one turn at a time, choose Chat. Together, these make up the three ways of working with Claude that the desktop app offers.